`${CLAUDE_PLUGIN_ROOT}` is what Claude Code plugins use for portable path references, and `plugin.json` is the plugin manifest. Both descriptions come from the README of the plugin-structure skill, part of the plugin-dev toolkit in the anthropics/claude-plugins-official repository. That skill treats usage of `${CLAUDE_PLUGIN_ROOT}` and configuration of `plugin.json` as two of its core subjects.